**Q: Is it too early to generate the report if I've only scored the unmodified version of my Claude app?**

Go ahead. In eval hill-climbing, the report builder, full or lite, can be run on the flow directory right after the baseline. Expect a reduced view, though. With a single variant on disk, meaning just `baseline/`, or with no `_state.json` yet, the full viewer displays only the Evals and Transcripts tabs. The Summary tab hides itself automatically because there is nothing to compare the baseline with. It stays hidden until a second variant, such as your first modified version of the app, exists in the flow directory.